Batch processing with the Claude API is available to Java applications through the Anthropic Java SDK. A developer who is looking for message batches finds them one level below the messages namespace of the client: the full path is `client.messages().batches()`, where `client` is an `AnthropicClient`.

```java
import com.anthropic.client.AnthropicClient;
import com.anthropic.client.okhttp.AnthropicOkHttpClient;

AnthropicClient client = AnthropicOkHttpClient.fromEnv();
var messageBatches = client.messages().batches();
```